While inspecting a declined request from her veterinary-notes assistant, a developer sees mention of a token tied to credit. Her retry code rebuilds the request from scratch and ignores it, and she wonders whether that matters.

This is fallback credit on Claude Platform: a refusal can have a credit token, and using it on a retry is called redemption. Redemption follows documented rules in three areas. The first says when a refusal has a credit token, so her code should not assume that one is always present. The second says what a retry must match, which bears directly on code that rebuilds requests freely. The third describes how each mode and each platform handles it, so she should read the rules for the mode and the platform that her assistant uses before changing the retry.